**Q: I built Anthropic's `ant` CLI with Go, and now my shell can't find the `ant` command. What did I miss?**

Check your `PATH` first. Installing the Claude API's CLI from source uses this command, which needs Go 1.26.11 or later:

```bash
go install github.com/anthropics/anthropic-cli/v2/cmd/ant@latest
```

The resulting binary goes into `$(go env GOPATH)/bin`. If that directory isn't already on your `PATH`, add it:

```bash
export PATH="$PATH:$(go env GOPATH)/bin"
```

It is also worth confirming that your Go version meets the 1.26.11 minimum, since `go install` for this CLI requires it, and that you kept the `/v2/` segment in the path.